Someone who wants an AI assistant connected to live crypto markets, prediction markets and their own trading accounts can find a plugin for that purpose in the Claude plugin marketplace on claude.com. The listing calls the connection secure and read-only, and it links Claude with the Gemini digital-asset exchange. The marketplace entry is titled "Gemini", while the description names the plugin Gemini MCP.